A bouquet-description service for florists emails "your account was disconnected" whenever a lookup returns anything other than the value it expects. Its developer wants the fallback branch to stop making claims the response doesn't support.

The lookup is the Linked billing status check, `GET /v1/user_profiles/{id}`, in Claude Platform OAuth. Two rules cover unexpected values:

- If `connection_status` is `null`, or its `type` is one the code doesn't recognize, the florist's link state is unknown. It counts as neither linked nor unlinked, so the email has no basis.
- If `last_revoked_reason.type` is unfamiliar, handle it as `other`.

The two fallbacks differ: an odd status becomes unknown, while an odd reason joins the `other` category. Both branches matter because Claude Platform OAuth is a Beta Service whose endpoints, parameters, and behavior can change.